Noor is organizing a family reunion from her Outlook.com address. The guest list lives in her cloud files, a cousin has shared a menu document, and she is writing invitations one at a time.

On a Free, Pro, Max, or Ultra plan she can connect that personal account through the Microsoft 365 connector and hand much of this to Claude. In OneDrive, Claude can search her own files, including shared items she has added to her OneDrive, so the cousin's menu is searchable once she adds it. Claude can also create, update, move, rename, and delete files. In Outlook, it can search her email and calendar, draft, send, and organize email, move messages to Deleted Items, manage calendar events, and send invitations to attendees. In some settings, such as **Auto**, Claude can send mail and change files without asking her first.